**What a customer-managed key protects in Claude Enterprise conversations**

A customer-managed encryption key (CMEK) lets a Claude Enterprise organization encrypt much of its Claude data with its own key rather than Anthropic's. Conversations are the core of that coverage. The customer's key encrypts chat content, including skills and plugins, as well as files attached to chats and files attached to projects. It also covers chats in the unified Claude experience, which brings chat and Cowork together, whether a member uses the web, Claude Desktop or the mobile apps. Backups and snapshots inherit the key.

Artifact content is covered both inside conversations and in the **Artifacts** tab. The types include Claude Design, Claude Slides, Claude Docs, Claude Data, Claude Motion, Claude Sheets, Claude Whiteboards and design systems, which are in beta. The retired standalone Claude Design app at claude.ai/design is a separate case: its data might not be encrypted under the customer's key.

Timing sets one boundary. Data written before the customer's key takes effect remains under Anthropic's key. Content indexed for search before that point also stays under Anthropic's key until it is updated or deleted, and revoking the customer's key does not lock it.

Scope sets another. Account data for the organization's users, including names, email addresses, profile pictures and device names, is encrypted with Anthropic's key. Cowork **Global instructions** and the **Instructions for Claude** section of Personal preferences are too. These two are set at the account level and shared across all of a user's organizations.